Bypass permissions mode in the Claude Desktop Code tab, the equivalent of the Claude Code CLI flag `--dangerously-skip-permissions`, is controlled differently by plan. On Pro, Max, and Ultra plans, you enable it with the Settings toggle. On Team and Enterprise plans it can also appear, and keeping it off there means setting `permissions.disableBypassPermissionsMode` to `"disable"` in managed settings.